**Is archive validation more thorough than repository validation?**

*My theory is that `validate_archive` gets every file, so it must scan them too, and a pass there means the marketplace sync is safe. Correct?*

No. In the Claude Enterprise Plugins API, `validate_archive` and `validate_repository` return the same report and stop at the same point. Each makes only the content checks that a marketplace synchronization starts with, and neither runs the content scan. Uploading the ZIP does not change that.

A plugin that shows no errors can therefore still fail or be skipped when the marketplace synchronizes. Files that the scan cannot check are one example, since validation reports no error for them. Read `valid: true` as "`marketplace.json` is well-formed and `plugin_errors` is empty", and confirm the real outcome after the synchronization runs.